The Slack connector, which lets Claude search and reference Slack messages, became available to Claude Pro and Max subscribers according to an Anthropic update dated January 26, 2026. It had launched on October 1, 2025 for Team and Enterprise customers. An editor's note on Anthropic's "Claude and Slack" post explains that its mentions of Max from before October 30, 2026 include what are now the Max and Ultra plans.